A contractor wiring up a live note-taker for a nonprofit's Zoom board meetings is unsure of the opening sequence. He knows his client has to introduce itself and later announce that it is ready, but not in what order or on which connection.

The Zoom plugin's RTMS connection architecture reference, in the partner-built folder of anthropics/knowledge-work-plugins, lays out the flow on the signaling connection, the control WebSocket of Zoom RTMS. The client sends a Handshake Request (msg_type 1). The Signaling Server returns a Handshake Response (msg_type 2), which contains `media_server.server_urls`, the location of the media server.

Client Ready (msg_type 7) comes later. He first completes the handshake on the separate media WebSocket, and only after that does he send msg_type 7. It goes out on the signaling socket, even though the step it follows took place on the media connection.